**Durable sessions, gateway autoscaling, multi-region routing: which of these does the claude-cookbooks Kubernetes tier for the Claude Agent SDK cover?**

None of the three. Anthropic's README for the pod-per-session Kubernetes example lists durable session storage, gateway autoscaling and multi-region routing among the things it does not give you.

The storage gap shows up when an idle pod is reaped. Transcripts are written to `/data`, which in this tier is the pod's ephemeral filesystem, so the next message on that `session_id` gets a fresh pod with no history. The README names two production options: mount a PersistentVolumeClaim at `/data` and have the gateway reattach it, which couples each session to a volume in one zone, or mirror `/data` to external storage with the SDK's `SessionStore`, which needs a small hook in `server.py` that the cookbook doesn't have yet.